**Any non-CI example of the On-Call Kit? How much effort?**

Yes, look in `examples/run1-webshop/` in Anthropic's anthropics/oncall-kit repository. It holds a complete run of the On-Call Kit for an on-call outside CI, and the run is fictional. It comes with the filled-in policy file and takes about 2 hours of total human time. In this kit, policy means thresholds, routing and severity, which live in `ONCALL.md` and are changed only by humans through a pull request. The webshop run complements the kit's main worked example, which is a CI/build-infrastructure on-call.